**Create Claude profile**

Create Claude profile is the option on claude.ai that starts setting up a Claude profile, the page where a user shares artifacts under a unique @name. It is reached in two steps: the user first selects their name or initials at the bottom left of claude.ai, and then selects Create Claude profile. Profiles and usernames are in beta on Max and Ultra plans, per Anthropic's December 15, 2026 changelog.